**Is the `sub` of an EKS projected token my IAM role ARN?**

*I'm writing a federation rule so an EKS pod can reach the Claude API, and I need to know which claims the token holds.*

No, a role ARN is the `sub` of tokens from AWS STS `GetWebIdentityToken`. An EKS projected service-account token is a JSON Web Token (JWT) signed by the cluster's OIDC issuer, which appears as `iss`. Its `sub` uses the Kubernetes form `system:serviceaccount:<namespace>:<service-account-name>`:

```json
{
  "iss": "https://oidc.eks.us-west-2.amazonaws.com/id/6FA42E7BFDE8549CB...",
  "sub": "system:serviceaccount:inference:inference-worker",
  "aud": ["https://api.anthropic.com"],
  "kubernetes.io": {
    "namespace": "inference",
    "serviceaccount": { "name": "inference-worker", "uid": "..." }
  },
  "exp": 1775524120,
  "iat": 1775523520,
  "jti": "..."
}
```

For Workload Identity Federation, the projection sets `aud` to `["https://api.anthropic.com"]`. The `kubernetes.io` claim gives the namespace plus the service account's name and uid, and `exp`, `iat` and `jti` complete the token.